**Pointing at an agent that lives outside the repository**

Sometimes a Managed Agents deployment file needs an agent or environment that has no managed file to point to. A path cannot work in that case, so the file carries the resource's ID:

```yaml
agent: agent_01...
environment_id: env_01...
```

The `...` stands for the rest of the real ID. A value that is neither a path to a managed file nor such an ID goes out exactly as it was typed. This is how the Anthropic CLI's `ant apply` handles references to unmanaged resources.